# Five durations in an EFS bucket's lifecycle rules, shortest to longest

Anthropic's setup file for customer-owned storage on Amazon S3 installs lifecycle rules that use five different day counts. Customer-owned storage belongs to Enterprise Frontier Safeguards (EFS, in beta) and holds a workspace's Sealed Safety Data in your own bucket, which has versioning on.

**3 days** appears twice. Old versions under `slab/` and `media/` are deleted after this long. Earlier versions of Transcripts and Safety Case summaries are also deleted 3 days after those files expire.

**7 days** is the limit for an incomplete multipart upload, which is then stopped.

**14 days** is the life of an S3 Inventory report. Amazon S3 writes daily reports on `slab/` and `media/` under `inventory/` in the same bucket. It writes two more, for the same prefixes beneath `safeguards-data/`, under `safeguards-data/inventory/`.

**28 days** is when Transcripts and Safety Case summaries expire.

**2,555 days**, about 7 years, applies to every other Safety Case file, including the responses that your team writes. An earlier version of such a file is kept for 2,555 days as well, and its count starts when it stops being current.

One more rule has no day count attached: leftover delete markers are removed.

A Safety Case therefore spans two schedules. The summary expires within a month, while the remaining files stay for years.

The bucket policy is a separate mechanism from these rules, and it touches some of the same objects. It denies permanent deletes of object versions under `slab/`, turns away any request made without TLS, and grants Amazon S3 the permission that it needs to deliver the inventory reports.